A pile of regular expressions sits between a weather alert service's agent host and its log search tool. The developer wrote them to chop the worker process's human-readable output into fields, and he would like to retire them.

The `ant` CLI worker, which serves self-hosted environments in Claude Managed Agents (beta), can emit structured output itself. Its `--log-format` flag sets the log output format. The default is `text`, which is what the developer has been parsing. The value `json` is meant for structured log ingestion:

```bash
ant beta:worker poll --log-format json
```

With that flag, the log search tool receives JSON and the text-parsing step can go. On his laptop, where he reads the output in a terminal, he can leave the flag off and keep `text`.